After two weeks of leave, Elena returns to find requests stacked up waiting for her sign-off. She is the customer admin for a solar installer's partner program, and she can't tell which items have waited longest or where to begin.

The `pending-approvals-triage` skill in the EULER for Partner Managers plugin builds the list she needs. According to the plugin's Claude marketplace listing, it uses EULER MCP tools to produce a prioritized, age-sorted worklist of everything awaiting a customer admin's approval. Three kinds of item are covered: partner applications, pending referrals, and pending deal registrations.

Because the worklist is prioritized and sorted by age, Elena gets an order to work through, with all three kinds of request gathered together. She adds the plugin through the "Add to Claude" link on its marketplace page.